Hannah left Claude partway through a large refactor overnight. In the morning the session had been terminated and the turn's edits were gone, although her operations team had said long sessions get released gently.

Her company uses a Claude Code self-hosted environment (public beta on Team and Enterprise plans), with runners on v2.1.260 or later. A session that reaches the `--kill-session-after-min` limit gets a grace window, 15 minutes by default, to be released. If it is still on the runner when the window ends, the runner terminates it, and any running turn's work is lost.

A session can stay that long when its turn waits on an approval that a non-MCP tool requests while that tool runs, or on an MCP server's `elicitation/create` request. The operations team can set the limit above the longest expected session and adjust the window with `SELF_HOSTED_RUNNER_MAX_LIFETIME_GRACE_MS`.